**A conversation between two engineers about a C# chart assistant**

*Mara:* I want Claude to call our reporting code from .NET. Do I write the back-and-forth myself?

*Devin:* Probably not. Anthropic's C# SDK has the tool runner, in beta. It runs a tool when Claude asks for it, handles the request/response cycle, keeps the conversation state, wraps errors, and gives you type safety and validation.

*Mara:* When would that be the wrong fit?

*Devin:* When a person must approve calls, when you want custom logging, or when a tool should run only under certain conditions. Those three cases call for the manual loop.

*Mara:* None apply. What does a tool look like?

*Devin:* You create a `BetaRunnableTool`. Its `Definition` describes the tool with a JSON schema, and its `Run` delegate is the code that fires on Claude's call.

*Mara:* Could a tool send back a chart image?

*Devin:* Runner tools can give multimodal results through content blocks, which may be text, image or document blocks. Whether a tool returns blocks or a plain string depends on each SDK's tool signature, so read the C# signature before you design around it.

*Mara:* We run Opus for analysis and Sonnet for summaries. Are both covered?

*Devin:* Compare your exact IDs. The supported Sonnet models are `claude-sonnet-4-6`, `claude-sonnet-5`, `claude-sonnet-5-5` and `claude-sonnet-5-6`. For Opus, the list is `claude-opus-4-5-20251101`, `claude-opus-4-6`, `claude-opus-4-7`, `claude-opus-4-8`, `claude-opus-5`, `claude-opus-5-5` and `claude-opus-5-6`.